**Q: Omitly plugin: which command checks a PDF before it goes out, and where does it run?**

The command is:

```
/check
```

It is included in Omitly, a plugin in the Claude marketplace that its listing describes as free on-device PDF tools for Claude. According to that listing, `/check` examines a local PDF for sensitive content that is still exposed or recoverable, and it is meant for use before the file leaves the machine.

As for where it runs, the listing says the check is on-device, meaning it happens on the user's own computer. The command's description adds that "the PDF never leaves your machine".